With dozens of drafted messages ahead of her, Noor, who owns a landscape design studio, has two worries: reading every line, and fixing the same awkward greeting again and again. Her email account is not connected either.

The outreach step of the grow-pipeline skill, in Anthropic's Small Business plugin, sets a review pattern for this. The owner reads message one in full, skims the shape of the rest, and then edits. The skill says to expect edits. Every correction folds back into the voice profile, the shared record of how the owner writes, so that it does not have to be made twice.

Without a mail connector, the outreach runs draft-only. Noor's messages arrive formatted to paste anywhere, and she sends them herself.